**Telling Anthropic which customer a request is for**

An engineer at a legal-billing product has been writing the law firm's name into each system prompt, hoping that this shows Anthropic whose traffic it is. The firm has just finished onboarding to Enterprise Frontier Safeguards (EFS) on Claude Platform.

The identifier that belongs on these calls is the firm's user profile ID. A user profile is the record of a customer that Anthropic approves for EFS, and its ID is stored with the platform's customer record. It goes in a header on every request for that customer:

```
anthropic-user-profile-id: <the firm's user profile ID>
```

Each request must also travel through the workspace that matches it, for example the workspace with EFS on when the platform holds the customer's bucket. Because this firm is the product's first EFS customer, the engineer verifies the setup before sending real requests. Protected health information never goes to a workspace with EFS on.